Helen administers her company's Claude Code setup and saved a ticketing system's credential in the organization's settings. She never copied it to the gateway machine that her team hosts, and she wants to know how it could get from the settings page to that machine.

The route is the reply to a check. The self-hosted Agent Proxy sends Anthropic a check, a description of a session's request, before it forwards the request. Anthropic stores the credentials saved in an organization's settings, and its answer to each check can carry secrets and tokens from those credentials back to the proxy. The proxy is the part that adds service credentials to a session's requests.

In her notes, Helen records that the ticketing credential is stored at Anthropic and that the path from Anthropic to the proxy can carry secrets.